`concurrent_membership_change` is one of the error codes that the Claude API's beta Remove User endpoint can return. It comes with HTTP status 409 in response to `DELETE /v1/organizations/users/{user_id}`, the call that removes a member from an organization. The code is found in the response body as the value of `error.details.error_code`, and it sits beside the general HTTP errors that any method may return.